The month-end-prep skill in Anthropic's Small Business plugin verifies processor fees on a Xero ledger by matching reconciled processor bank lines net-to-net against the processor's settlement report. It keeps the settlement CSV path available for two cases: a processor with no bank feed, or an owner who wants fees checked. When a payout has no bank line at all, because the feed is not set up or the bank is manual, the skill falls back to the CSV match described in paypal-settlements.md.